**Can I cap advisor calls in the computer-use-best-practices demo? What happens at the cap?**

You can, at two levels. The experimental advisor tool in this claude-quickstarts demo lets the executor model consult a more capable model, and two config fields limit its use. `advisor_max_uses` is a per-request cap, and `advisor_max_conversation_uses` applies across the conversation.

Once `advisor_max_conversation_uses` is reached, the loop drops the advisor and also strips the advisor's result blocks from the history. The stripping is needed because the API rejects orphaned results.

The README lists three other related fields: `advisor_model`, `advisor_caching` for advisor-side prompt caching, and `advisor_reminder_interval`, the number of turns without an advisor call after which a short reminder is added.